Three AI-powered meeting features are tabulated for developers who work with the Zoom Meeting SDK on Windows: a meeting summary, questions and answers about the meeting, and an enhanced recording. In that order, their identifiers are `SMART_SUMMARY`, `QUERY` and `SMART_RECORDING`, and together they come under the name AI Companion. The table that lists them sits near the end of the Windows AI Companion guide, `ai-companion.md`, which belongs to the partner-built Zoom plugin for Claude in the anthropics/knowledge-work-plugins GitHub repository.